Session threads are where the agents of a workflow run do their work in Claude Managed Agents (beta). A run executes a program that the session's agent wrote, and each agent in it gets a thread of its own, created by the server as the workflow needs it. These threads can be listed, read, and streamed like any child thread, and you answer their tool calls from the primary stream. Stopping them goes through the agent: ask it to stop the run.